`api.wif.*` and the `mcp-tunnel` Secret call for different handling in a programmatic-access install of Anthropic's MCP tunnel Helm chart (Claude Platform, research preview). The first group, which includes the federation rule ID and organization ID, consists of identifiers rather than secrets, so it does no harm in Helm's release-history Secrets. The second holds the tunnel token and TLS private keys generated by the setup component. Its namespace should get the organization's standard protections for Kubernetes Secrets.